To keep a dashboard fresh, a site reliability engineer wrote a timer inside her Python Model Context Protocol (MCP) server. Every minute it asks the connected client's language model to summarize recent logs, whether or not anyone called the server:

```python
async def background_task():
    while True:
        await asyncio.sleep(60)
        await session.create_message(...)  # NOT ALLOWED
```

This is standalone sampling (a server asking the client for an LLM call), and SEP-2260 (created 2026-02-16, Final) prohibits it. Server-initiated `roots/list`, `sampling/createMessage` and `elicitation/create` requests on independent communication streams, unrelated to any client request, are not supported and **MUST NOT** be implemented. Future transport implementations are not required to support the pattern. She should move the summarizing step into the processing of a client request such as `tools/call`. SEP-2260 is a historical record, so she also checks the current MCP specification.